# Turning on Cyber Verification Program access in Claude Enterprise

Mireille runs IT for a shipping company on Claude Enterprise. Anthropic emailed to say the security team's application was approved, yet the analysts see no change when they study malware samples.

The approval was for the Cyber Verification Program (CVP), which gives verified security professionals fewer interruptions from Claude's cyber safeguards. On Enterprise plans, approval doesn't switch it on. An Owner or Primary Owner has to assign it to a custom role:

1. Go to **Organization settings > Programs** and select "Give access" next to the approved tier.
2. Pick a role, or type a name for a new one.
3. Add the groups that need access.
4. Check the total, then select "Give access."
5. Confirm that the tier's status reads "Active."

Selecting the tier's name then shows Mireille who has access.